**Microsoft Entra ID instead of an API key for Foundry?**

*Our team authenticates with Entra ID. I was told the Anthropic Ruby SDK's Foundry client only takes a key. True?*

That's not accurate. `Anthropic::FoundryClient`, the Anthropic Ruby SDK's client for Microsoft Foundry, accepts `azure_ad_token_provider:` for Microsoft Entra ID in place of `api_key:`. Pass it to the constructor together with `resource:`.

For key-based access, give the constructor `resource:` and `api_key:`:

```ruby
client = Anthropic::FoundryClient.new(
  resource: "your-resource",
  api_key: "your-api-key"
)
```

You can also set the `ANTHROPIC_FOUNDRY_RESOURCE` and `ANTHROPIC_FOUNDRY_API_KEY` environment variables instead of passing those two arguments. The class is part of the main `anthropic` gem.